`policy_mode: layered` is a setting in the `managed` block of the Claude apps gateway's `gateway.yaml`, placed beside `policies`. It makes the gateway apply every policy that matches a user, going down the list as far as the first `match: {}` catch-all policy. The default mode, `first_match`, takes only the first matching policy and merges it onto the catch-all. Every gateway replica must run Claude Code v2.1.316 or later to use `layered`.

```yaml
managed:
  policy_mode: layered
  policies:
    - match: { groups: [no-web] }
      cli:
        permissions: { deny: ["WebFetch"] }
    - match: {}
      cli:
        availableModels: [sonnet]
        enforceAvailableModels: true
```